**Q: I write mods for Claude Code. Can a mod rewind or clear the conversation itself, or block the user's `/clear`? And will my wildcard hooks notice anything new?**

Claude Code 2.1.333 covers all three. A mod (plugin code that hooks events and calls the `$` APIs) can call `$.session.load` to resume, clear, branch or rewind the conversation between turns.

A matching `session.load` event fires for `/resume`, `/clear`, `/branch` and `/rewind`, and a mod can veto it. The release also added a `session.state` event with the states busy, waiting and idle, along with `state` on `$.session.info()`.

Wildcard hooks do see more traffic. Existing hooks on `*` or `session.*` now hear both `session.load` and `session.state`.